The second team at a freight insurer to adopt GitHub Actions deployments builds a claims-summary tool. Copying an example, they are about to add a fresh trust entry for GitHub's tokens, then learn that the first team registered one last year under the name `gh-oidc`.

When an organization on the Claude API already has a federation issuer for GitHub Actions, the Anthropic Terraform provider shouldn't create another. The team imports the existing issuer into Terraform and sets `name` to the name it already has:

```hcl
resource "anthropic_federation_issuer" "github" {
  name       = "gh-oidc"
  issuer_url = "https://token.actions.githubusercontent.com"
}
```

One check remains. If this issuer backs a federation rule with the `org:admin` scope, any later change to the issuer has to be made in the Claude Console. The team's own rule references it through `issuer_id = anthropic_federation_issuer.github.id`.